A museum's developer has finished a bulk Claude job that wrote captions for a photo archive. She wants each caption as a plain string for the catalog database, yet what she gets back is a nested object holding a list.

That shape is normal for the Message Batches API, Claude's asynchronous bulk processing. A succeeded result wraps a message at `result.result.message`, and the message's `content` is a list of content blocks, each with a `type`. The Anthropic Python SDK code picks out the text by checking that type:

```python
for result in client.messages.batches.results(batch.id):
    if result.result.type == "succeeded":
        msg = result.result.message
        caption = next((b.text for b in msg.content if b.type == "text"), "")
```

The generator passes over blocks of other types, and `next` returns the text of the first `text` block. Its second argument is the fallback: a message with no text block yields an empty string.